Priya runs a small catering business. She spends her evenings copying client emails into a Claude chat, asking for a reply, and pasting the answer back into her Google inbox by hand.

Claude's Gmail connector removes that copying. Once her Google account is connected, Claude can search her email and answer questions from what it finds. It can also act for her: draft, send, reply to, forward, and label email, move it to Trash, or mark it as spam.

She should know one thing before her first request. In some settings, such as the **Auto** permission mode, Claude can send and change email without asking her first. If Priya wants to see each reply before a client does, she should select **Manual** under **Permission mode**, if her message box has that setting, and leave the Gmail tools that make changes at **Needs approval**.